A teacher's silent aside, a task for students and the lesson's target standard each get a different callout kind in the `k12-lesson-plan-creation` skill from anthropics/k12-teacher-skills. Reminders like "don't resolve yet", conferring moves and watch-fors, which the teacher reads without speaking them, are marked `kind: teacher-note`. Anchor tasks, exit ticket prompts and practice problems displayed in the plan are marked `kind: student-task`. The target standard, the single anchoring fact of an artifact, is marked `kind: special` and usually appears only once. All three are variants of the `callout` block in the skill's `lesson.json` content file.

```json
{"type": "callout", "kind": "teacher-note", "label": "…", "text": "don't resolve yet"}
```